**Can Claude tell me which device Spotify is on and move playback to another one?**

With the Spotify plugin from the Claude marketplace on claude.com, it can. The plugin's listing describes two related abilities: seeing where Spotify is currently playing, and switching devices to keep listening. The exact wording is "Easily see where Spotify is playing and switch devices to keep listening wherever you are." This capability is listed alongside the plugin's discovery features, which include asking for songs, artists, albums or playlists and finding podcasts and audiobooks that match a listener's interests.